# Design note: why cma-dispatcher acks last

`cma-dispatcher` (anthropics/anthropic-cli) moves work items from a CMA environment's queue into per-session Kubernetes sandbox pods. An ack tells the queue that an item is handled, and an acked item never comes again, so the dispatcher orders its steps as collect, record, ack.

**Collect.** The pod's `fetch` container calls `GET /work-item`. The item counts as collected only when the response has been written to the connection; if the write fails, the item stays available for the retry. Repeated calls from the same pod return the same item until the dispatcher closes it, which happens when the pod's worker exits or the pod is gone.

**Record.** After collection, the handoff is written on the session's claim as the pod's UID and its worker's restart count. Writing it no earlier means a claim never shows a handoff that did not take.

**Ack.** The ack waits for the record. Were the order reversed, a dispatcher that restarted between the two steps would find an unrecorded claim, judge the pod holding the session's token stale, and suspend it mid-turn. The claim is also stamped `anthropic.com/last-active`.

Two rules cover the unhappy cases. A pod that never asks within the handoff wait (`-handoff-wait`, default `120s`) loses the assignment, and the item is left for the queue to redeliver. The poll's reclaim window is twice that wait, and a redelivered item that its pod still holds is acked at once.

One pod collects at most one item. Its worker is either still running that item or has exited without running another, so a new item is kept for the pod that follows the Sandbox's suspend.